**Why an old Claude invoice still lacks your tax number**

An invoice that Claude has already completed will not change when the account's billing details are edited, since retroactive updates to such invoices are not possible. Edits apply from future billing cycles onward. For a subscriber on a paid Claude account who signed up without a tax number and supplies it afterward, the earlier invoices remain without it. This rule covers both adding and updating the Tax or VAT ID after signup.